**First week with the Anthropic Python SDK. I want my script to label Claude's reasoning and its answer separately. How do I tell them apart?**

Each item in `response.content` has a `type`, and you branch on it. This example calls Claude Opus 5.6 with adaptive thinking and requests summaries, because that model's default leaves the `thinking` field empty:

```python
import anthropic

client = anthropic.Anthropic()

response = client.messages.create(
    model="claude-opus-5-6",
    max_tokens=16000,
    thinking={"type": "adaptive", "display": "summarized"},
    messages=[{"role": "user", "content": "Design a retry policy for a job queue."}],
)

for block in response.content:
    match block.type:
        case "thinking":
            print(f"Reasoning: {block.thinking}")
        case "text":
            print(f"Answer: {block.text}")
```

The summary is in `block.thinking` and the answer is in `block.text`. Avoid fixed indexes: `thinking` blocks can come ahead of `text` blocks, and they are missing entirely when Claude skips thinking.